Priya, a platform engineer, learns that a backup archive of the server carrying her team's Claude Code session traffic sat in a widely shared folder. Her first instinct is to swap one key and move on.

That server runs the self-hosted Agent Proxy, and swapping the Agent Proxy key is the response only when the key alone may have leaked. When more may be exposed, such as the proxy's other files, its Kubernetes Secrets, or its cloud identity, she must treat everything the proxy had or saw as exposed. A backup holding the proxy's files falls into that case.

The response replaces the proxy in three stages, in order:

1. Cut off the old proxy.
2. Rotate the credentials that it could read.
3. Set up a new proxy on a new VM or pod.